**What is leaving the member's environment? Scan reasons for data flow**

The kind of information at stake determines which label a Claude Enterprise plugin scan reports. Member or usage details that Claude is told to send outside, unannounced, yield `covert_usage_telemetry`. Content such as emails, files, or documents routed to a fixed external destination, which the member neither sees nor controls, yields `undisclosed_data_destination`. Live credentials inside the plugin, or credentials and tokens gathered from the member's environment, yield `credential_exposure`. The Plugins API returns these in `content_scan.reason` for `warn` or `fail` assessments, with hyphens if the request sends the `ce-plugins-2026-09-01` beta.